A support engineer has three odd tickets about a customer's Zoom integration. The "Common Gotchas" table in the Zoom plugin's rate-limits reference (Anthropic's knowledge-work-plugins repository) covers each.

In the first ticket, the first request of the day returned a 429, the "Too Many Requests" status. The reference's explanation is that another app on the account used the quota, since limits are shared across all apps on an account.

In the second, the customer sees different limits than documented. The step to take is checking the account type: Free, Pro or Business+.

In the third, the daily limit was hit unexpectedly. This happens because Heavy and Resource-Intensive APIs share a quota. In the main REST API, the combined daily limit is 30,000 on Pro and 60,000 on Business+.